A Claude Slides deck can be delivered entirely from the keyboard. Advance with Space, Right arrow, Down arrow, or Page Down, and go back with Left arrow, Up arrow, or Page Up. A digit from 1 to 9 jumps to that slide when the deck is long enough, Home and End reach the first and last slides, and F toggles full screen. All of this begins at the toolbar's "Present" control: Tab to it, open its menu with Return, and choose "Present" with Return again. Pressing Escape stops the show and puts focus back on that control.